When a colleague changes her surname in Zoom, a help-desk technician wants his log to read "Smith became Smith-Jones" instead of showing only the new name. He needs both the before and the after.

In the example `user.updated` payload from the Zoom plugin's WebSockets event reference, both are present. The plugin is a partner-built Claude plugin in Anthropic's knowledge-work-plugins repository. `user.updated` fires when user details are changed, and its example places `payload.old_object` beside `payload.object`. The `object` holds the user's current values, while `old_object` holds the previous value of the field that changed:

```json
"payload": {
  "account_id": "abcD3ojkdbjfg",
  "object": {
    "id": "user789",
    "first_name": "Jane",
    "last_name": "Smith-Jones"
  },
  "old_object": {
    "last_name": "Smith"
  }
}
```

He reads `payload.old_object.last_name` for the old surname and `payload.object.last_name` for the new one.